**cognee-remember**

`cognee-remember`, part of the Cognee Memory plugin for Claude Code, writes data permanently into the Cognee knowledge graph. It accepts a data category, which is one of user, project or agent. The category tags the stored data with the correct `node_set`, the tag that makes filtered retrieval of that data possible later.